A desktop captured at a very high resolution can't be handed to Claude as is if the image exceeds the model's image limits; it has to fit before your application returns it. Whatever full screenshot you do return sets the pixel space for the coordinates in Claude's requests, and that remains true after a `zoom` action. Both rules belong to the computer toolset, `computer_toolset_20260801`, which is the current form of computer use on the Claude API.